**`claude --version` and backups before a self-hosted Agent Proxy update**

`claude --version`, run as the proxy's account, prints the Claude Code version to record before updating a self-hosted Agent Proxy on a VM:

```bash
sudo -u agent-proxy -H /var/lib/agent-proxy/.local/bin/claude --version
```

Use your own unit's account and path. Record the version for a rollback along with the unit (the systemd service file), settings, request hook, and file owners and modes. As root, copy the unit, its drop-ins, and any hooks folder or `EnvironmentFile=` file it names into a folder only root can read or write. Omit the key and CA files.